`systemPrompt` is the Claude Agent SDK option that sets Claude's instructions. A custom value replaces the default Claude Code instructions entirely. The TypeScript AskUserQuestion HTML previews demo relies on that behavior: its server supplies its own `systemPrompt` to turn Claude into a branding assistant. An app that wants to retain the defaults and add to them uses `systemPrompt` with `append` instead.